**The logs show durations clustered near 1,800 seconds**

An on-call engineer for a code-migration service notices that the biggest jobs end after roughly 1,800 seconds, and the continuation worker has nothing to send afterward.

The worker expects a resumption token from Resumable Messages, a beta feature that lets a later request continue a paused turn. The service never sets a server timeout, so the API plans to work for the default 60 minutes. On Claude Models on Google Cloud (Anthropic managed), however, a request can end after 30 minutes without a token, which matches the logs and is a possible cause.

The fix is to send the beta header `resumption-2026-10-08` and a top-level value from 15 to 29:

```json
"server_timeout_minutes": 20
```

The turn can then pause first with `stop_reason: "server_timeout"`. Other conditions can also prevent a token, so she should watch for `resumption` of type `unavailable` in `stop_details`.